Because all of its infrastructure already sits in AWS, a regional airline's crew-rostering team has chosen Claude Managed Agents on Amazon Bedrock. A developer needs Terraform blocks for an agent and for the notes it remembers about roster rules, and wonders which resource names apply.

The Anthropic Terraform provider (beta) has three types specific to that platform:

| Need | Type |
| --- | --- |
| Agent | `anthropic_beta_bedrock_agent` |
| Memory store | `anthropic_beta_bedrock_memory_store` |
| Memory | `anthropic_beta_bedrock_memory` |

On Amazon Bedrock only these Bedrock types are used, so `anthropic_beta_agent` and its siblings stay out of the file. The provider block sets `platform = "bedrock"`, `aws_region` and `aws_account_id`, and omits `organization_id`. Two conditions apply to the run itself: `AWS_BEARER_TOKEN_BEDROCK` must be unset or the provider stops, and Terraform runs as an IAM role, not an IAM user.